**Error `-32021` when a call doesn't declare `upload`**

Error `-32021` is what a Claude connector's MCP server returns, without running the tool, when three conditions hold together. The server advertises `upload` in the experimental `io.modelcontextprotocol/files` extension. The `tools/call` request doesn't declare `upload`. A file argument, meaning a tool argument that takes a user's file, has a `size` above 0 and no `data`. The `data` field is the extension's place for a file's bytes inside the call itself. In a call that declares `upload`, Claude doesn't send `data`.